**A labeled HSM key in `us-east5` from the command line**

To get an HSM-protected encryption key that already carries the organization label for Claude's customer-managed encryption keys (CMEK), one gcloud CLI command sets the purpose, protection level and label together. This example uses the `us-east5` location:

```bash
gcloud kms keys create <your-key-name> \
  --project=<your-project-id> \
  --location=us-east5 \
  --keyring=<your-keyring-name> \
  --purpose=encryption \
  --protection-level=hsm \
  --labels=anthropic-org-<ORGANIZATION_UUID>=true
```

The label takes the lowercase Anthropic organization ID. If no Google Cloud KMS key ring is available yet, run `gcloud kms keyrings create <your-keyring-name> --project=<your-project-id> --location=us-east5` beforehand.